**Q: Just confirming: when Claude for Legal redrafts a policy to fix a regulatory gap, that's a proposal someone still has to review?**

A: Yes. In the regulatory-legal plugin of Anthropic's Claude for Legal repository, `/regulatory-legal:policy-redraft` produces a marked-up redraft of a policy that closes a gap, and the redraft is a proposal for the policy owner's review. That matches the repository's general rule that every plugin output is a draft for attorney review.

The plugin also tracks rules that are still open for comment. `/regulatory-legal:comments` reviews open comment periods and their deadlines for NPRMs (notices of proposed rulemaking).